# Questions and answers: what does the `VideoCall` example show in each state?

The Zoom plugin's React hooks reference in anthropics/knowledge-work-plugins ends its tour of `@zoom/videosdk-react`, the official React SDK for Zoom Video SDK, with a full `VideoCall` component. Much of its interface depends on values returned by hooks.

**What appears while the join is in progress?** When `isLoading` from `useSession` is true, the component returns only the text "Joining session...".

**What appears after a failure?** With `isError` true, it returns `Error: {error?.message}` and skips the call interface.

**And if nothing is loading or failing, yet the user is outside the session?** The check `!isInSession` returns "Not in session". All three returns come before the call interface.

**When are shared screens displayed?** `ScreenShareContainerComponent` is rendered only if `screenshareUsers.length > 0`, where `screenshareUsers` is the result of `useScreenShareUsers()`. Inside it, each `userId` maps to a `ScreenSharePlayerComponent`.

**How does the user share a screen?** A button calls `startScreenshare({ audio: true })`, and `<LocalScreenShareComponent ref={ScreenshareRef} />` provides the local preview. Both `startScreenshare` and `ScreenshareRef` come from `useScreenshare()`.

**Why might the Mute button be missing?** The audio control, driven by `useAudioState`, offers "Join Audio" and calls `toggleCapture` as long as `isCapturingAudio` is false. Otherwise it shows a button calling `toggleMute`, which reads Unmute when `isAudioMuted` is true and Mute when it is false.

**What decides the video button's text?** The value `isVideoOn` from `useVideoState` does: the label is Stop Video when it is true and Start Video when it is false. A click calls `toggleVideo()`.